The `journal-entry-prep` skill in Anthropic's finance plugin gives four considerations for amortizing prepaid expenses over their benefit period. It advises maintaining an amortization schedule with start/end dates and monthly amounts, and verifying that new prepaids are added to that schedule promptly. It also advises reviewing for prepaid items with immaterial amounts that should be fully expensed, and checking for cancelled or terminated contracts that require accelerated amortization.